**Where to set `sshClientPath` for Claude Desktop**

`sshClientPath`, the key that pins the `ssh` program for Claude Desktop SSH remote sessions (version 1.46388.1 or later), must be set everywhere settings are managed. If a bootstrap server or the Enterprise Admin Console leaves the key out, the value from device management is canceled. A bootstrap server should also return each platform's path only to devices of that platform.